The beta header `output-300k-2026-03-24` applies to the Message Batches API, where it raises the output limit to as much as 300k tokens. Nine models support it: Claude Opus 5.5, Opus 5, Opus 4.8, Opus 4.7, Opus 4.6, Sonnet 5.5, Sonnet 5, Sonnet 4.6 and Haiku 5.5. Claude Mythos 5.1 is absent from that list, and its stated maximum output is 128K tokens, the synchronous Messages API limit.